**I'm fairly new to HR analytics, and a colleague told me the Visier integration for Claude can say something about who might leave, beyond just how people are performing today. Did she have that right?**

She did, going by what the Visier listing in the Claude marketplace claims. Attrition predictions, meaning forecasts about employees leaving, are one of four kinds of insight it names. The other three are work performance, employee satisfaction, and retention of key team members. Two of the four topics, attrition and retention, therefore concern people leaving or staying. You get these insights by asking Vee questions about your people and work data in Visier, and the listing notes that a Vee subscription is required.